Three clusters share one HashiCorp Vault at a warehouse-robotics startup, so the admin mounted a Kubernetes login method per cluster, at paths like `k8s-east`. The fleet-monitoring agents run on a self-hosted Claude Managed Agents server in the east cluster, and it must use that path.

`secret_store.kubernetes.mount_path` tells the server where Vault mounts the Kubernetes login method. Its default is `kubernetes`, so this team overrides it:

```yaml
secret_store:
  type: hashicorp_vault
  address: https://vault.example.com
  prefix: fleet/
  kubernetes:
    role: cma-east
    mount_path: k8s-east
```

At each login, the server presents the service account token found at `secret_store.kubernetes.service_account_token_file`, which defaults to `/var/run/secrets/kubernetes.io/serviceaccount/token`. The Vault role named in `role` must be bound to the server's service account. The AppRole login method has a matching setting, `secret_store.approle.mount_path`, whose default is `approle`.